The document controller at a plant looks after the CAD models that production works from. Hearing that an engineer plans to generate a batch of alternatives from one of them, he asks whether the original will be changed and how anyone will know which revision was used.

The variant manifest contract in Anthropic's claude-for-manufacturing plugin answers both questions. The manifest describes the design variants produced by the `design-space-explore` skill. Its contract says the base model is never modified: variants are new documents or clearly named configurations.

The starting point is recorded in the optional header field `base_model`. When present, it carries `document_ref`, `name` and `version`, as in the contract's worked example:

```yaml
base_model:
  document_ref: "fusion://Fairview/BracketUpper/v7"
  name: "Bracket, Upper, 4471"
  version: 7
```

A manifest written by hand sets `base_model` to null.